**Blameless retrospective: a test upload that reached production**

*Summary.* On a Tuesday afternoon, a support engineer uploaded a draft version of our `updating-crm-records` Agent Skill through the Skills API, intending only to try it. An Agent Skill is a folder of instructions (`SKILL.md`) and bundled files. Within minutes, sales agents in production were following the draft.

*Why an upload had this reach.* The Skills API, which provides the endpoints to upload, version and manage Skills, distributes them at the level of the workspace, so every member of the workspace has access to an uploaded Skill. (Claude Models on Google Cloud (Anthropic managed) handles sharing differently; this incident did not involve it.) Our production requests left out `version`. A request without `version` runs the latest version, no matter which member uploaded it, and the switch is immediate.

*What was skipped.* The engineer assumed that an approved Skill could take small edits freely. An update counts as a new deployment: it needs a full security review, and the full evaluation suite has to run before the version is promoted. Neither had happened. When we ran the suite afterward, the draft failed.

*Recovery.* We still had the earlier version, so we pointed production back at it as the last known-good version.

*Actions.*
1. Name a specific version of every Skill in every production request.
2. Send each Skill update through full security review and the complete evaluation suite before promotion.
3. Keep the previous version available after each release, and revert to it at once if the new version fails evaluations in production.